**Q: Am I right that the Quality Register in Claude for Manufacturing only points to the 8D and doesn't hold its contents?**

You are. The rule in the root-cause-capa skill is that "the row carries references, never content." The NCR (nonconformance report) and the 8D corrective action report show up in the register row as their identifiers plus a one-line summary. Cost data from the internal 8D stays out, and so does anything from the redacted customer pack.

Supplier information is handled the same sparing way. When purchased material is the leading candidate cause, the supplier signal itself stays on the plugin's Supply Chain page, and the Quality Register carries only the supplier-caused flag.